An engineer wants to add a behavior to the Anthropic SDK for TypeScript that should apply however a message is sent, and her first draft is a new copy of one method with a longer name. The CLAUDE.md of the anthropic-sdk-typescript repository steers away from that pattern, which it calls `xWithY` method variants. Cross-cutting behavior goes in middleware or in request options. Placed there, it reaches `create`, `stream` and `toolRunner` alike.

Her change also includes a helper that sends requests of its own, and two more rules cover it. A helper that makes requests accepts `requestOptions`. It also tags its requests with `helperHeader(...)`, which comes from `src/internal/stainless-helper-header.ts`. She drops the method variant, moves the behavior into middleware, and gives the helper both `requestOptions` and the tag.